A portfolio generator for wedding photographers keeps each gallery's captions under `galleries/`. Its handler opens whatever file name comes back from Claude, and a code reviewer points out that a value such as `galleries/../../config.txt` would climb out of that folder.

That escape is called directory traversal. Claude's text editor tool (`text_editor_20250728` for Claude 4 and later models on the Claude API) works on the developer's local filesystem, so the application should validate each `path` before it reads or writes. One way in Python:

```python
import os

def is_allowed(file_path, root="galleries"):
    root = os.path.realpath(root)
    target = os.path.realpath(file_path)
    return os.path.commonpath([root, target]) == root
```

The check belongs in front of all four commands, `view`, `str_replace`, `create` and `insert`, since each one carries a `path`. A rejected call can be answered with a `tool_result` block that holds an error message and `"is_error": true`.